**I'd like to try our own KMS key for a week and fall back to Anthropic's if we don't like it. Doable?**

No. For an Enterprise Frontier Safeguards (beta) workspace on Claude Platform on AWS, attaching a customer-managed key is permanent. It also turns off some features, so read the limitations of customer-managed keys and what changes with a key before you save.

If you decide to go ahead, the key must already be created in AWS KMS and registered with Anthropic. You can then select it under **Encryption key** on the workspace's Data retention page in the Claude Console, and your data is encrypted with it. The key is optional: leave it unattached and the workspace uses an Anthropic-managed key.